In a Claude Platform organization, the Workspace Limited Developer, Workspace Developer, and Workspace Admin roles each allow a member to create API keys inside the workspace where they hold the role. Two key types are available to them: personal keys and legacy workspace keys. This rule does not extend to the Claude Code workspace, which Anthropic creates automatically to hold Claude Code traffic. There, Claude Code mints a per-user key at sign-in, and nobody can create keys manually from the Claude Console.